**Several engineers ask for the deployment key**

Imagine a group of engineers each requesting a copy of the Enterprise Admin API key that a pipeline uses to give teams their plugins in Slack. Anyone holding that key can put a plugin into a Claude Tag Bundle, which means adding code to Claude's sessions, so the list of holders should stay limited. No combination of permissions is required for this in the Claude Tag API, a beta restricted to Claude Enterprise organizations. A single scope grants the ability, and its name is `write:claude_tag`.